Agents, sessions and environments each get their own entry point when Claude Platform is used from C#. For agents the path is `client.Beta.Agents`, for sessions it is `client.Beta.Sessions`, and for environments it is `client.Beta.Environments`, where `client` is an `AnthropicClient`. Together with related namespaces, these paths are how Anthropic's official C# SDK supports the feature called Managed Agents, which is in beta.